**Size limits for Zoom Team Chat message cards**

A message card is the structured message that a Zoom Team Chat chatbot sends. It has an optional `head` and a `body` array of components such as text, buttons, key-value fields and dropdown menus. The partner-built Zoom plugin in Anthropic's `anthropics/knowledge-work-plugins` repository documents these cards in the message card reference of its team-chat skill, and that reference gives five numeric limits.

| Part of the card | Maximum |
|---|---|
| Text of a message | 4,096 characters |
| Text on a button | 40 characters |
| A field's key, and separately its value | 256 characters each |
| Options in a dropdown | 100 |
| Buttons in one message | 5 |

Three of these limits count characters and two count items. Among the character limits, message text has by far the most room at 4,096. A field is a key-value pair displayed in columns, and the 256-character allowance applies to the key and to the value individually. Button text is the tightest, at 40 characters.

The two item counts concern interactive components. Buttons sit in an `actions` component, but the cap of 5 is stated per message. A `dropdown` is a select menu whose choices are listed in `select_items`, and it can offer up to 100 of them.

For trying out a design, the same reference names the Team Chat App Card Builder at https://appssdk.zoom.us/cardbuilder/. It lists three uses for the tool: previewing card designs, testing layouts and generating JSON.